A university librarian gets an email from a biology department: the faculty are trying Anthropic's Bio-Research plugin and ask which academic publisher it reaches. He needs an accurate reply that separates what is supplied from what is only suggested.

The plugin, kept in the `anthropics/knowledge-work-plugins` GitHub repository, handles this through its Journal access category, written `~~journal access` in plugin files as a placeholder for whichever tool the user connects. The included server is Wiley Scholar Gateway, from John Wiley & Sons, which gives access to academic research and publications. Elsevier and Springer Nature are named in `CONNECTORS.md` as other options, not as included servers.

His reply can add that the plugin describes workflows by category, so any MCP server, the integration type it relies on, works for journal access.